Luis, an administrator at a Claude Enterprise organization, built a report of usage per claude.ai Project and found a large line with no Project at all. He wonders whether his request was malformed.

The request can be perfectly correct. On the Claude API's beta endpoint `GET /v1/organizations/analytics/usage` (Get Token Usage By Dimension, called with a `read:analytics` or Admin API key), `group.claude_project_id` is null unless `group_by[]=claude_project_id` is sent, and it can still be null when it is sent. That happens for usage outside a Project, for products that do not record a Project, for most usage from before Project IDs were captured, and for some usage that had no Project assigned when it ran.

Because the null value mixes these four cases, Luis should label that line as having no recorded Project instead of claiming that all of it happened outside Projects.